**Can Claude Cowork prepare offer packages automatically each morning? And will that run with my laptop asleep?**

It can run on a schedule. Ask Claude to set up a scheduled task, or open Scheduled in the sidebar. With a custom `/offer-package` skill saved, you could prompt:

```
Set up a scheduled task for weekdays at 9am: check the hiring folder for candidates who moved to Offer overnight, run /offer-package for each, and write the email draft, filled offer, and HTML deck to Hiring/<role>/offers.
```

A sleeping laptop is a problem if the task uses a folder on your computer. In that case, keep the computer on and awake with the Claude desktop app open so Claude can access the folder.